**Putting away a finished Code tab session**

Before setting aside a Claude Desktop Code tab session that ran in its own Git worktree, save anything you need, since work in that isolated copy can be lost. Should Desktop ask about uncommitted changes, **Archive anyway** discards them, while canceling lets you commit. To file the session among your archived sessions, point at it in the sidebar, open the menu that belongs to it, and choose **Archive**.